Suppose a coding agent already created in Claude Managed Agents should now always write tests. From Java, the change uses three pieces of information: the ID from `agent.id()`, the present version from `agent.version()`, and the new system prompt. The version and prompt go into a builder for `AgentUpdateParams`, whose full name is `com.anthropic.models.beta.agents.AgentUpdateParams`. That object and the ID are then handed to the SDK's beta method `client.beta().agents().update`.

```java
var params = AgentUpdateParams.builder()
    .version(agent.version())
    .system("You are a helpful coding agent. Always write tests.")
    .build();
client.beta().agents().update(agent.id(), params);
```